Organization data in Anthropic's Compliance API has two parts for Claude Enterprise customers. You can enumerate linked organizations, members, roles, and directory groups, and you can read the effective settings in force for each organization. With a key covering the parent organization, the top-level container that centralizes identity, the directory endpoints return data from every linked claude.ai and Claude Console organization. These endpoints require a Compliance Access Key carrying the relevant scope.